# Repeated tool calls and live widgets in Claude MCP Apps

An MCP App is a widget that Claude renders in the conversation when it calls a connector's tool. Every such call produces its own iframe. If Claude calls a cart tool three times, three cart widgets are mounted, and the host offers no API that removes the first two when the third arrives. By default, all three remain live.

Live copies also act on their own. Each one can send messages, and each one can send model-context updates, which are data the widget makes available for Claude to read. Claude gets that data through a tool call; it does not arrive with the user's message. Because every copy does this independently, an earlier cart can keep sending updates alongside the newest one.

For a widget that stands for a single piece of state, such as a shopping cart or a dashboard, only the most recent instance should stay interactive. The pattern that achieves this is called instance supersession. The server mints an election key for each tool result, the widgets compare keys over the browser's `BroadcastChannel`, and earlier instances disable themselves.

The channel works because of how Claude hosts the iframes. All widget iframes belonging to one connector are served from one sandbox origin on `*.claudemcpcontent.com`, and the iframe sandbox includes `allow-same-origin`. A `BroadcastChannel` opened in any one instance consequently reaches every other instance from that connector in the current conversation. One exception applies: setting a fixed `ui.domain` can make the channel's scope wider than that.